`claude_tag_category` is the spend category for Claude Tag (Claude in Slack) on rows from the legacy Claude Enterprise endpoint `GET /v1/organizations/analytics/cost_report` (scope `read:analytics`). Its values are:

- `engaged`: a person addressed Claude in a channel or thread
- `proactive`: Claude responded without being addressed
- `scheduled`: a scheduled routine ran
- `monitoring`: Claude watching a channel it was asked to monitor
- `dm`: direct messages with Claude

The field is filled only when `claude_tag_category` is in `group_by[]`, and it is null for usage that is not Claude Tag. New categories may be added over time.